**A write outside the working directories fails in Claude Code**

Claude tries to write a file, the path lies beyond the session's working directories, and the tool call fails whichever permission mode is active. No action is required when the location is one that Claude wasn't supposed to write to. One wording of the refusal is shown below, and it names the setting responsible, `permissions.blockWritesOutsideWorkingDirectories`.

```text
<path>: Writes outside the working directories are blocked (permissions.blockWritesOutsideWorkingDirectories). Add the directory with /add-dir, or remove that setting and restart Claude Code.
```